Adding an allow rule for `Glob` or `Grep` to a settings file won't make those tools appear in Claude Code on macOS, Linux, or WSL, platforms whose default tool set omits them. One way to get them is to name them when the session starts. For exactly one of the two, list it in `--tools`, which supplies just what is listed. For the pair, mentioning one of them in `--allowedTools` is enough. Sessions run through the Agent SDK use its equivalent options.